The Zoom Rooms Location table in the Zoom plugin's granular OAuth scopes reference covers ten API endpoints, from adding and deleting locations to reading their profiles, settings and structure. Each of them is listed twice: once with a `zoom_rooms:` scope ending in `:admin` and once with the same scope ending in `:master`. "List Zoom Room locations" shows the pattern:

```
zoom_rooms:read:list_locations:admin
zoom_rooms:read:list_locations:master
```